Every time Wen rewords the summary line of the database-migration helper in her published Claude Code plugin, she types a dozen sample requests one by one and tallies in a notebook whether Claude used it. The routine is slow, and she often skips it.

Her helper is a skill, a `SKILL.md` file of instructions, and because it ships in a plugin she can measure how often it triggers across realistic prompts. She writes an eval case with a `tool_used: Skill` grader (a grader is what scores a run) and runs it with:

```bash
claude plugin eval
```

She repeats the run after each description change. This approach applies to skills that ship in a plugin. It measures triggering, which tells her that Claude found the skill, so she evaluates output quality separately.